On Chartography, Anthropic measured an advisor pairing that did worse than having no advisor. The executor, the model running the loop, was Claude Opus 5.5 at `low` effort, and the advisor was Claude Fable 5.1. The pairing scored 61.7, which is 7 points below the executor alone at the same effort and beyond run-to-run noise. Cost was about the same as the solo run, and the advisor was consulted on just 1 of 300 tasks.